**To save space I only store the `tool_use` block from Claude's reply, then rebuild the message when my function finishes. With thinking on, is that enough?**

No, keep the complete assistant message. After your tool result arrives, Claude picks up the same response it had started, and it depends on the reasoning that produced the call. The follow-up request to the Claude API should therefore contain that message whole: every `thinking` block and every `redacted_thinking` block, in the order Claude originally returned them, along with the `tool_use` block. A message rebuilt from the tool call alone leaves that reasoning out. If you would prefer not to manage this yourself, use the tool runner, which returns the thinking blocks on your behalf.